Step 4 of the patent workflow in the `/claim-chart` skill (Anthropic's litigation-legal plugin) is titled "Dependent claims — execute, don't gesture". It tells Claude to produce actual rows, not a placeholder note, that chart the additional limitations of every asserted dependent claim against the target. The parent dependency is noted, and the skill states that infringement or invalidity of the dependent requires the parent's. The rows use this header:

```markdown
| [#] | Element (verbatim) | Accused feature (or prior-art disclosure) | Evidence (pin-cited) | Mapping | State | Verified |
|---|---|---|---|---|---|---|
```